A middle school math teacher works in a state whose standards use their own codes and wording. She doesn't want her tiered handouts labeled with a national version that her principal won't recognize.

Anthropic's `k12-lesson-differentiation` skill covers this when the Learning Commons Knowledge Graph is connected. For math, Claude resolves the standard with `find_standard_statement`, passing `academicSubject="Mathematics"` and, when the state is known from the skill's Step 0 state detection, `jurisdiction="<state>"`. If jurisdiction is passed and the Knowledge Graph returns a state-specific standard, Claude is told to use that standard's code and text verbatim. The CCSS fallback chain, defined in rule R3 of the skill's math.md file, applies only if the teacher's state is not known or inferrable.